All the containers show as running, and a local request to the demo server answers. Still, the developer of a recipe-costing tool for bakeries has no proof that Claude can reach anything on her VM from the outside.

For MCP tunnels for Claude Platform (research preview) deployed with Docker Compose, the end-to-end check is a call to an upstream MCP server made from Anthropic's side. An upstream server is one listed under `routes` in the proxy config, and it can be attached to a Managed Agent or the Messages API.

Her config includes the sample MCP server under the `echo` subdomain:

```yaml
routes:
  echo: http://hello-mcp:9000
```

The routed URL to call is therefore `https://echo.<your-tunnel-domain>/mcp`. For a tunnel domain of the form `abcd1234.tunnel.anthropic.com`, that becomes `https://echo.abcd1234.tunnel.anthropic.com/mcp`. If the call fails, the MCP tunnels troubleshooting guidance covers connectivity, TLS and routing issues.